**One of our Claude Code runner pools vanished. Can the activity feed tell me what it was called, or do I only get an ID?**

You may get both. Deleting a self-hosted runner pool for Claude Code is recorded in the Compliance API feed (`GET /v1/compliance/activities`) as a `claude_code_runner_pool_deleted` activity. Its `runner_pool_id` field identifies the deleted pool, with a value such as "ccpool_01HX...". The `display_name` field holds the pool's display name at deletion time, but it is optional and can be null, so key your own processing on `runner_pool_id` and treat the name as extra information when it is present.